**Step 5 (Output) for ELA lessons in `k12-lesson-plan-creation`**

Step 5 (Output) in the SKILL.md of Anthropic's `k12-lesson-plan-creation` skill is the point at which Claude is told to register ELA content in the `shared` part of `lesson.json` and compose the `documents[]` array. The ELA mapping starts with the subject and the standard:

```
shared.subject:       "ELA"
shared.standard_code: the CCSS-ELA standard, verbatim
shared.standard_text: the CCSS-ELA standard, verbatim
```

The subject value is the string `"ELA"`, and the standard goes into its two fields without rewording.